A data engineer whose team works on AWS is setting up Claude Code for the first time and wants it to run through Amazon Bedrock. He isn't sure what to configure first, or how to tell whether his credentials work.

Since version 2.1.92, Claude Code has included an interactive setup wizard for Amazon Bedrock. He reaches it from the login screen by selecting "3rd-party platform". The wizard then guides him through four things:

1. AWS authentication
2. Region configuration
3. Credential verification
4. Model pinning, which fixes the model to be used

Credential verification is the step that addresses his doubt about whether his access works, and it comes as part of the same guided flow as signing in, choosing a region and pinning a model.